# Design note: department cost report for Claude Tag

**Goal.** Show each department its share of spend on Claude Tag, Claude in Slack, for showback now and chargeback later. The organization is on a Claude Enterprise plan, which the Usage and Cost Analytics API requires.

**Data source.** The page at `claude.ai/analytics/claude-tag` was ruled out because it breaks spend down by channel and by kind of work, never by user. The report instead calls the beta cost endpoint, `/v1/organizations/analytics/cost`, grouped by `claude_tag_user_id`. That grouping yields one row for each attributed Slack user, meaning the user Claude did the work for, and we map those users to departments ourselves.

**Scope.** We filter with `products[]=claude-tag`, which restricts results to Claude's usage in Slack. Channel work and DMs from members without a connected Claude account fall inside it. So do one-to-one DMs from members who have connected a Claude account, even though those bill to the sender's own seat. Readers should not assume that every reported amount came from the organization's usage balance.

**Billing.** The report changes nothing about how Anthropic bills the work. Attributing channel spend to a person does not move it to that person's seat, and it still bills to the organization's usage balance. Any chargeback is our own internal accounting.

**Unattributed spend.** Rows with a null user ID get a separate line, because they belong to no department's members.

**Possible extensions.** The same endpoint can group by `slack_channel_id` and by `claude_tag_category`, so those views need no second data source.